**Q: How does Claude for Manufacturing's onboarding handle handoffs to other skills, and whose name goes on an approval?**

The plugin's `onboarding` skill, which sets it up for one plant, gives Claude three rules here, all following `shared/replies.md`. A record handed to another skill is saved and summarised, and it is never pasted into the reply as raw YAML. Memory blocks, such as the `## Plant context` block that holds the plant's configuration, are written where the plant's memory lives. The name on an approval is asked for and is never taken from the account. If a quality manager approves the setup draft, the skill has Claude ask for the name to record instead of filling it in from the signed-in account.